`scripts/comment.py`, the comment helper in the docx skill of Anthropic's anthropics/skills repository, writes the parts that a Word comment needs inside the .docx archive. These are `comments.xml`, `commentsExtended.xml`, `commentsIds.xml` and `commentsExtensible.xml`, along with the relationships and the content-type overrides. The script also assigns comment IDs automatically, so the command that creates a comment does not state one for it.